The Messages API model list for classifier refusals on the Claude API has twelve entries and the status Available. Classifier refusals occur when a safety check declines a request. The Fable and Mythos families supply six entries: Claude Fable 5.2, 5.1 and 5, and Claude Mythos 5.2, 5.1 and 5. The others are Claude Opus 5.6, 5.5 and 5, Claude Sonnet 5.6 and 5.5, and Claude Haiku 5.5. Some other platforms, such as Amazon Bedrock, list a different set.